**Q: I'm new to all this, so bear with me. My React Native app has some people who run Zoom meetings and others who just attend. Do both groups get in using the same call?**

They use different calls. According to the Zoom plugin for Claude, a partner-built plugin in the anthropics/knowledge-work-plugins repository, the Zoom Meeting SDK flow for React Native branches on the user's role. Someone attending as a participant goes through `joinMeeting`. A host goes through `startMeeting`, which is the path that comes with a ZAK. Whichever branch is taken, the next stage is the same: the native Meeting SDK UI and session run. In the plugin's recommended order, the app has already checked `isInitialized()` before either call.